A bold field in the outline of a science teacher plan is rendered as a `labeled` block, as with this line:

```markdown
**Anchoring Phenomenon:** [one sentence]
```

Lesson phases take `phase_header` blocks, while the Performance Expectation (PE), the misconceptions and the exit ticket take `from_shared` blocks. These blocks fill the plan's sections, one section per `##` heading of the outline. The mapping is specified for the `teacher_plan` document in `references/science.md` of the `k12-lesson-differentiation` skill, in anthropics/k12-teacher-skills.